**Q: Surely order doesn't matter inside a continue request? I write "the export finished" and then attach the async tool's result below it.**

Order does matter on a Messages API message thread (beta header `message-threads-2026-08-12`). A late result, the result of an async tool call sent in a later request, has two placement rules. It belongs in the first message of the continue request, and inside that message it comes before any text. Your note has to move below the result. In the Python SDK:

```python
reply = client.beta.messages.create(
    model="claude-opus-5-6", max_tokens=16000,
    messages=[{"role": "user", "content": [late_result, note]}],  # result block, then text block
    thread={"type": "continue", "previous_message_id": previous_id},
    betas=["message-threads-2026-08-12"],
)
```

Correct placement doesn't rule out a 404 `thread_not_found` on this request, so keep your replay path ready.